**Pre-call commentary in Claude's tool use**

Pre-call commentary is the sentence or two that Claude often writes to the user before a tool call in the Messages API. On Claude Opus 5.6 or another Claude model with `tool_choice` at `auto`, a question about San Francisco's weather and time might draw the line "I'll help you check the current weather and time in San Francisco." The remark lets users see what is happening and makes the exchange conversational. Its phrasing is not fixed. Application code should handle it like any other text that the assistant generates and assume no formatting convention.